`useSessionUsers()` is a hook in `@zoom/videosdk-react`, the React SDK for the Zoom Video SDK. It provides real-time access to all participants in the session, with reference stability. Its return value is an array of Participant objects, which carry fields such as `userId`, `displayName` and `bVideoOn`. The code below prints each name with that person's video state.

```tsx
const participants = useSessionUsers();

participants.map(p => (
  <div key={p.userId}>
    {p.displayName} - {p.bVideoOn ? 'Video On' : 'Video Off'}
  </div>
));
```